A running club's race-results bot answers questions like "who improved most since spring?" by pasting a spreadsheet of every finish time into the Claude API prompt. As the seasons accumulate, members wait longer before the reply starts, because each uncached row adds to time to first token on every call that sends it.

Code execution fits tabular data of this kind. It lets Claude query the file in a sandbox, so the full table need not sit in the prompt. This is one way to make data access efficient and reduce input tokens.

The gain is not guaranteed. Querying a file can add a call or add tokens elsewhere, and the model may spend turns retrieving figures that it used to read directly. Timing both designs on an eval of typical member questions shows which to keep, and the switch should be made between conversations.